Tom, an instructional technologist with Canvas administrator rights, has the new LTI key form open under Admin -> Developer Keys. He is connecting Canvas LMS to Claude for Education and pauses at two fields that both seem to want a name, wondering whether they should differ.

For the Claude LTI Developer Key, they hold the same text. Tom enters these values:

- **Key Name:** Claude LTI
- **Title:** Claude LTI
- **Description:** a short description of the LTI 1.3 app

The Description has no fixed wording, so Tom writes a brief line of his own about the app. The Claude LTI is the LTI 1.3 integration that Claude for Education administrators and LMS administrators set up in Canvas, and this key is the first stage of that setup.